Nothing has ever been scored in the repository of a new Claude-powered camping-gear advisor, so there is no folder for results. Its developer expects to try several prompt versions later and wants them easy to compare with the first run.

When starting fresh, the default is for the eval runner to write into `.claude/hillclimb/<flow>/baseline/`, where `<flow>` names the flow being measured. A hillclimb loop, if one is run later, adds its variants as siblings under the same parent:

```
.claude/hillclimb/<flow>/
  baseline/
  v1/
  v2/
```

The runner writes to `baseline/`; `v1/`, `v2/` and later directories come from the loop. This layout is a default, not a requirement. A project with a results layout it already likes can keep it, provided each case holds its full transcript, `usage`, cost and grade from the same model call.